Every citation gets flagged as unverified when installed legal skills have no research tool to work with. To avoid that, a user whose installed plugins need one should connect it before the first installed skill that cites authority: Cowork users go to Settings → Connectors, while Claude Code users authorize it at a skill's prompt. Claude gives this advice at the close of the `cold-start-interview` skill of the legal-builder-hub plugin, published in anthropics/claude-for-legal.